A cloud-security dashboard runs on Claude Platform on AWS. Its developer copied a snippet that posts to `/v1/user_profiles/{id}/action_urls` with an `action` object, hoping to give a customer a way to connect to Anthropic's Verification Portal.

On Claude Platform on AWS, the enrollment link, which lets an end customer link its user profile to its own Anthropic organization, is created through a different, beta endpoint. The request line and required beta header are:

```
POST /v1/user_profiles/{id}/enrollment_url
anthropic-beta: user-profiles-2026-08-18
```

Replace `{id}` with the user profile's ID. No request body is sent, so the `action` object from the snippet goes away. The response carries `url` and `expires_at`, the same two fields that `action_urls` returns, so code that reads the link and its expiry time from those fields can stay as it is.